Tomás maintains the internal ticketing service at a game studio. Requests now arrive from Claude Code sessions running on the studio's own machines, and he has been trusting them based on their source IP address, which says nothing about who started the work.

In a Claude Code self-hosted environment (public beta, Team and Enterprise plans), every session receives a JSON Web Token (JWT) signed by Anthropic in the `CLAUDE_CODE_SESSION_ACCESS_TOKEN` environment variable. By verifying it, Tomás's service can confirm that a request came from a session in the studio's environment and identify the user or service identity that created the session.

One setup breaks this. By default, a session behind a self-hosted Agent Proxy gets a token that works only through the proxy, and internal services can't verify it. To verify session tokens, Tomás must register the runner directly.